After each deployment, a release coordinator records which revision of the team's Claude instructions is newest and when it last changed. She asks which values Terraform reports back.

The `anthropic_skill` resource of the Anthropic Terraform provider (public beta) manages a Claude skill, a directory of files with a `SKILL.md` at its root, and it has seven read-only attributes. `latest_version_id` is the ID of the newest version, and `updated_at` is when the skill's latest version was last updated, which covers both of her needs. `id` is the skill's unique identifier, `type` is the object type, and `created_at` is when the skill was created. `source` says where the skill comes from and is `custom` for a skill that Terraform manages. `source_sha256` maps each file's `path` to its lowercase-hex SHA-256, for files uploaded through a `file` block's `source` argument.